**Monitoring parallel work in Claude Code**

Claude Code can work on several tasks at once, and the command for checking progress follows from the way the work was started. Four entry points cover background sessions, named background subagents, the background of the current session, and dynamic workflows.

Background sessions are Claude sessions that you hand a task to and leave running. The command `claude agents` opens agent view, a research preview, which puts every session on one screen along with its state and marks the ones that need your input.

A subagent is a delegated worker inside one session that does a side task in its own context and returns a summary. When a subagent has a name and runs in the background of the current session, typing `@` and the first letter of that name shows its status.

The `/tasks` command takes a wider look at the current session. It lists each item running in the background there, and from the list you can check on an item, attach to it, or stop it. Subagents that have already finished appear in the list too, so an entry in `/tasks` is not proof that something is still running.

A dynamic workflow is a script that runs many subagents and cross-checks their results. Its command is `/workflows`, which lists both running and completed runs, the phase that each run is in, and how many agents have finished.

In short form, the pairings are `claude agents` for background sessions, `@` plus a first letter for one named background subagent, `/tasks` for the current session's background items, and `/workflows` for workflow runs.